**Fast failures that flatter the average**

Diego's home-made timing script said his ticket-booking MCP server got quicker as traffic rose. In fact the server was rejecting many calls instantly, and those near-zero times pulled the average down.

The MCP Inspector's load test avoids that distortion. It measures latency per call on the client, in milliseconds, and reports two separate objects. `latencyMs` covers the successful calls only, and `errorLatencyMs` covers the failed ones. Failures that return instantly therefore can't make a struggling server look fast.

```bash
mcp-inspector --cli <server> --method tools/call --tool-name search \
  --tool-arg query=mcp --load --load-concurrency 20 --load-duration 30
```

Either field is `null` when it has no calls, so any script that Diego writes has to handle that value. A run without failures has a `null` `errorLatencyMs`, and a run without successes has a `null` `latencyMs`.